A contractor named Tomasz is asked to add a one-click "send this to the developers" button to a client's email assistant. He has an empty TypeScript file and no idea what it has to expose.

The client's assistant is built on the email-agent demo in `anthropics/claude-agent-sdk-demos`, where such buttons are called actions and each is defined by a template file. The `forward_bugs_to_engineering` example in the demo's Actions Specification (v2) shows the shape. It imports three shared types from `../types` and has two exports: `config`, which holds the metadata and parameter schema, and `handler`, the async function that does the work.

```typescript
import type { ActionTemplate, ActionContext, ActionResult } from "../types";

export const config: ActionTemplate = { /* id, name, description, icon, parameterSchema */ };

export async function handler(
  params: Record<string, any>,
  context: ActionContext
): Promise<ActionResult> { /* ... */ }
```

Tomasz reads his inputs from `params` and reaches email and AI operations through `context`.